A real estate listing tool extracts fields such as price and parking spaces from agents' descriptions. Its schema marks optional fields with `nullable`. Requests went through on Claude Opus 5.5, yet the first call to Claude Opus 5.6 comes back with a 400 error.

The keyword is the thing to fix. When a request uses structured outputs or strict tool use, both of which hold the model to a schema, Claude Opus 5.6 returns a 400 error for most keywords that aren't part of JSON Schema. `nullable` is one such nonstandard keyword.

Acceptance by Claude Opus 5.5 says nothing about whether a schema will pass on the newer model. The developer should go through the output schema and every strict tool definition, then remove or replace each keyword that falls outside JSON Schema before sending traffic to `claude-opus-5-6`.